After each flight, a high-altitude balloon club uploads its telemetry file and has an agent on Claude Managed Agents analyze it. The member writing the cleanup script wonders what needs deleting and what goes away without help.

A mounted file exists twice, and the copies have different lifetimes. Creating the session makes a session-scoped copy, visible as `session.resources[0].file_id`, and that copy is garbage-collected with the session. The original upload stays until it is deleted explicitly with `files.delete(uploaded.id)`. In TypeScript:

```ts
const uploaded = await client.beta.files.upload({ file })
// ... create the session with file_id: uploaded.id and run it ...
await client.beta.files.delete(uploaded.id)
```

The script should therefore keep the ID that the upload call returned and delete that file once the club no longer needs it. The session's copy has a different ID and needs no cleanup call.